A pull request at a fitness-coaching app touches forty files, adding a US location flag to every Claude API call. The author's reasoning is that the organization had opted out of global routing under the old system, and that the old switch has since been replaced.

The pull request can be closed. Workspaces of organizations that used the legacy US-only opt-out were migrated automatically to these data residency settings:

```
allowed_inference_geos: ["us"]
default_inference_geo: "us"
```

The first setting restricts the workspace to US inference. The second supplies `"us"` whenever a request leaves out the `inference_geo` parameter. All requests made with the workspace's keys keep running on US-based infrastructure, with no code change and no action required.

Pricing for legacy models is unaffected by the migration. On Claude 4.6 and later models, US-only inference costs 1.1x the standard rate.